**Will the Claude API cut off a response when the task budget hits zero?**

It won't. A task budget (`output_config.task_budget`, in beta on the Messages API with the `task-budgets-2026-03-13` header) is a soft hint: Claude receives a token countdown for the agentic loop and paces itself against it, but the API does not stop it there. A supported model such as Claude Opus 5.6 might occasionally go past the budget when it is partway through an action and interrupting would be more disruptive than finishing.

The limit that is enforced on output tokens is still `max_tokens`. When a response reaches that number, it is truncated and comes back with `stop_reason: "max_tokens"`.